`stop_reason` on a `session.status_idle` event in Claude Managed Agents (beta) shows why a session went idle. When `stop_reason.type` is `requires_action`, the session is waiting on you. In that case `stop_reason.event_ids` lists the events it is waiting on, so you know which ones to answer. You reach this event by listing the session's events filtered to the type `session.status_idle`.